An admin who wants Claude costs broken down along the company's existing org chart can filter by SCIM groups, using the ones the IT team already maintains. The same view sets each kind of output beside what it cost, including files edited, artifacts created, and the skills and connectors used, with figures available per group and per user. Anthropic announced these capabilities on July 2, 2026 for the Claude Enterprise admin analytics dashboard.